`cloudflare-containers/` and `cloudflare-worker/` are the new names of two directories in the Claude Managed Agents self-hosted sandboxes examples. Before the examples moved from claude-cookbooks to claude-quickstarts, those directories were `cf/` and `cf-worker/` respectively. Three others, `daytona/`, `modal/` and `vercel/`, came across with their names unchanged. The quickstart version also includes two directories that it added, `docker-memory/` and `archil/`.